Platform administrator Chen is about to rebuild a container image with Claude Code plugins preloaded, and a colleague suggests building from a personal fork because it is handy. Two rules for plugin seeds, the plugins directories populated at build time, bear on that choice.

First, the company's managed settings already declare the same marketplace name in `extraKnownMarketplaces`. When user or managed settings declare a seed marketplace's name there, the seed has to be built from that declared source and `ref`.

Second, policy doesn't exempt seeds. The managed allowlist `strictKnownMarketplaces` and blocklist `blockedMarketplaces` check the source recorded for a seed marketplace too. Whichever source the seed was built from must be allowed.

Chen builds from the repository and `ref` named in managed settings, and confirms that the allowlist permits that source.